Agent Skills are not HIPAA eligible. The feature gives Claude modular packages of instructions, metadata and optional resources such as scripts and templates, and its data handling status under HIPAA is "Not eligible". Two kinds of API traffic are covered by that status: the `/v1/skills` endpoint, and `/v1/messages` requests made with `skills`.